The Messages API, called normally and outside any batch, can handle retries of refused Claude batch requests. A second Message Batch (asynchronous processing of many requests) is optional for this job. With only a few results showing the stop reason `refusal`, sending each one directly to another model avoids waiting for a further round of batch processing to finish.